The first entry in `messages` can be a `role: "system"` message in the Claude Messages API only in one case: its content is empty and it does nothing but set the effort level. A system message holding `text`, `tool_addition` or `tool_removal` blocks (the last two belong to the tool changes beta) cannot open the array. Instructions meant to apply from the very start go in the top-level `system` field. These rules concern the select models that support mid-conversation system messages.

```json
{
  "system": "You are a concise travel assistant.",
  "messages": [{"role": "user", "content": "Plan a weekend in Lisbon."}]
}
```